**Preflight checklist: four things to confirm before risk detection runs**

Self-hosted Claude Managed Agents runs on your own server, and its risk detection feature, which reviews agents' sessions for risks, is switched on from the console on that server. Access to the self-hosted product itself comes through your Anthropic account team. Once you have it, work through this list before touching the switch.

1. **Release.** The server must run a self-hosted Claude Managed Agents release that includes risk detection. If the installed release lacks it, upgrade the server.
2. **Role.** The person doing the setup needs the `admin` role in the console.
3. **Model.** Claude Haiku 5.5 has to be available at your inference provider. Concretely, the inference credential that the server uses must be able to call `claude-haiku-5-5`.
4. **Email, if you want alerts.** Risk detection's email alerts depend on email being set up on the server beforehand.

With those items settled, decide which agents belong in the review, because you make that choice during activation. Select **Risk detection** in the console and click **Turn on risk detection**. In the agent list, uncheck each agent that should stay out, then click **Turn on for all agents**.

That last click has immediate consequences. The first check begins at once, the content of recent sessions goes to your inference provider, and you are billed for those calls. Confirm that the agent selection is right and that whoever owns the inference bill expects the charges before you click.